**Q: Someone at my firm mentioned Harvey. What is it, and what does it have to do with Claude?**

Harvey is a legal AI company with a domain-specific AI platform, meaning one built for legal work in particular. It integrates the reasoning of Claude, Anthropic's AI model, into that platform to help customers with contract analysis, due diligence and litigation. Those customers range from global law firms to Fortune 500 enterprises. Anthropic published a customer case study on the company, titled "Harvey transforms legal work with Claude." It lists Harvey's industry as legal, its company size as small, its location as North America, and the Anthropic product it uses as the Claude Platform.